**`usage.output_tokens_details` in `AgentOutput`**

`usage.output_tokens_details` is part of the usage data in Agent tool results, whose type is `AgentOutput`, in the Claude Agent SDK for TypeScript. Version 0.3.228 began carrying this field through in those results. A consumer that inspects the result of an Agent tool call and wants the output token details depends on version 0.3.228 or later of the TypeScript SDK.